The **Test users** list of a Linked billing app (Claude Platform OAuth, beta) names the people who can link their organizations before the app is live. It remains editable after you submit the app and the status becomes **In review**, and also after a **Not approved** result: you can add people and remove them. Test users hold on to their connections in both states. Once Anthropic finishes reviewing, the outcome shows on the app's page in the Claude Console, and the person who published the app usually gets it by email.